Customer satisfaction, abbreviated CSAT, hasn't moved in a decade, and voice is the highest-intent channel, according to a webinar page on claude.com. Explaining why both hold is one of the things that the session says viewers will learn. The speakers are Marius Buleandra of Anthropic's Applied AI Team and Nikhil Gupta of Vapi, and the on-demand webinar is called "Voice and Intelligence: Building the Human Interface for Customer Experience".